Out of the box, the SDK worker for a self-hosted Claude Managed Agents environment, `EnvironmentWorker`, serves the built-in toolset. Swapping one of those tools for your own implementation, or adding a new one, means dropping a level. First create an `AgentToolContext(workdir=, client=, session_id=)`. Next, produce the tool list with `beta_agent_toolset(env)` if you write Python or `betaAgentToolset(env)` if you write TypeScript. Finally, hand that list to `tool_runner()`, the lower-level runner that takes the tools.